**Q: Coworker saw my PR and asked how I got Claude Code to do it. Best way to reply?**

Send the exact prompt you typed. That is the advice in the Claude Code champion kit from the Claude Help Center, under the behavior called "be the person people ask". With the real prompt in hand, your coworker can apply it directly to a task of their own.

Something concrete and runnable matters because most adoption efforts stall in the gap between being curious about a tool and using it successfully for the first time. A working prompt removes that gap. If the question came in a shared channel, reply there, since a public answer gives the whole team something to build on.